At 2 p.m., Tomás, the platform lead at a game studio, added a rule denying `WebSearch` to one team's policy on the Claude apps gateway and redeployed. Ten minutes later a programmer reported that Claude Code could still search the web, and Tomás wondered whether the deployment had failed.

The delay is expected. Policies live in the `managed` block of `gateway.yaml`, and an edit to a policy's contents, once redeployed, reaches connected Claude Code clients on their next managed-settings poll. That poll happens within an hour, so Tomás should allow up to that long before he treats the rule as broken.

Two exceptions limit this timing. Some changes apply only at the next launch of Claude Code, so a running session doesn't pick them up from a poll. Claude Desktop also follows its own schedule, and the one-hour figure describes Claude Code clients.